**Q: I've been treating a missing `source_ref` and a missing `reading_basis` on a tolerance as the same problem. Does `quote-build` in claude-for-manufacturing handle them identically?**

It handles them differently. In the plugin's intake form contract, each `specs` entry describes a characteristic and its tolerance; `source_ref` says where it was found, and `reading_basis` says how it was read.

```yaml
- { characteristic: "flange thickness", nominal: "0.250 in", tolerance: "±0.005 in", reading_basis: general_note, source_ref: "4471-B-drawing.pdf:p2, view B, zone B2; general note 1" }
```

Without `source_ref`, `quote-build` blocks that spec, because an unsourced tolerance is an inference, not a requirement. Without `reading_basis`, it only degrades, meaning the work carries on with a caveat: the tolerance is treated as unverified and listed for the estimator at Gate 3, the step 8 confirmation of design, tolerance reading and operation list.